# Specification: inputs for a C# service that creates customer-linked EFS workspaces

**Purpose.** The service calls the Admin API on Claude Platform to create a workspace with Enterprise Frontier Safeguards (EFS) for a customer who holds their own Amazon S3 or Google Cloud Storage bucket. It assumes that Anthropic approved the customer's user profile and that the bucket is already registered.

**Credential.** The create-workspace call needs a credential that can attach storage. The credential for onboarding calls isn't the one to use.

**Inputs.** Three inputs fill four fields. The C# names below are also the names in the Go SDK.

| Input | C# field | Admin API field | When set |
| --- | --- | --- | --- |
| Customer's user profile ID | `UserProfileID` | `user_profile_id` | Always |
| Registered bucket | `SafeguardsStorage` | `safeguards_storage` | Always |
| The same registered bucket | `TranscriptsStorage` | `transcripts_storage` | Always |
| Customer's key | `ExternalKeyID` | `external_key_id` | Only if a key was registered |

**Requirement 1: a single bucket input.** The service accepts one bucket per customer and writes it to both storage fields.

**Requirement 2: no reassignment.** The user profile ID is what links the workspace to the customer, and the link can't be changed or removed. The service must refuse to hand an existing workspace and user profile to a different customer, since the newcomer's safety data would land in the original customer's bucket under the original customer's key.

**Requirement 3: confirm before attaching a key.** An operator reviews the key before the call goes out, because attaching it can't be undone. Anthropic's record of the key can't be deleted, and archiving the workspace and deleting the user profile doesn't change that.